**Which model IDs can run a tool loop with thinking?**

*Need the complete list for a config allowlist, older models included.*

Twenty models across five families support the Claude Messages API tool loop with thinking, where Claude returns a `thinking` block and a tool call, then answers once your code sends the result:

- **Fable:** `claude-fable-5-2`, `claude-fable-5-1`, `claude-fable-5`
- **Mythos:** `claude-mythos-5-2`, `claude-mythos-5-1`, `claude-mythos-5`, `claude-mythos-preview`
- **Opus:** `claude-opus-5-6`, `claude-opus-5-5`, `claude-opus-5`, `claude-opus-4-8`, `claude-opus-4-7`, `claude-opus-4-6`, `claude-opus-4-5-20251101`
- **Sonnet:** `claude-sonnet-5-6`, `claude-sonnet-5-5`, `claude-sonnet-5`, `claude-sonnet-4-6`
- **Haiku:** `claude-haiku-5-5`, `claude-haiku-4-5-20251001`

Copy the IDs exactly. Two of them end in a date suffix, `claude-opus-4-5-20251101` and `claude-haiku-4-5-20251001`, and the others do not.